The AskUserQuestion Previews demo, a branding assistant in Anthropic's `anthropics/claude-agent-sdk-demos` repository, round-trips questions from the Claude Agent SDK's `canUseTool` callback to a browser over WebSocket. It also demonstrates plan mode steering Claude toward asking clarifying questions before it acts. Anthropic publishes this demo for local development only, and it should not be deployed to production or used at scale.